**An event moves, changes, stalls or appears twice**

An Access Transparency event that an earlier run saw at one log index may now be served at another, without an index, or with different leaf bytes. If it falls within the current run's window, that is a verification failure. So is an event whose index no checkpoint covers 24 hours after it was first seen, and an activity `id` found at two indices or with two different contents at the same index in one run or one `events FILE` input. Anthropic's verifier for the beta transparency log, `axt-verify`, reports each of these with exit status `1`.